**Questions and answers on the limits of Claude for Manufacturing's live dashboards**

The Claude for Manufacturing plugin publishes an Operations Command Center and a Quality Register for each site as Claude artifacts. These answers follow the plugin's `live-dashboard.md`.

**Are all command-center pages now live dashboards?**
No. Apart from those two, each command-center page remains what `command-center.md` describes: it is offered in the conversation with its placement line.

**Does publishing a dashboard change anything in SharePoint or the ERP?**
It does not. The artifact store is part of the user's Claude account, so a publish there is not a write to M365 or to a system of record. The read-only rule for M365 in `artifact-style.md` still applies, and skills get no write path into SharePoint, Teams, the ERP, the CMMS or the quality system.

**Can a skill publish straight over an existing dashboard?**
Not without reading it first. The skill calls `Artifact` action `read` with the dashboard URL and then publishes with the same `url`. According to the file, a publish that skips the read is refused.

**If a publish fails, can the skill offer to try again later?**
No. A fallback run is one where the publish tools were unavailable or a call failed and the page is delivered in the conversation. On that run the skill must not offer to publish "later" or "once X is confirmed," since nobody has scheduled such a run. The words "updated," "published," "scheduled" and "shared" are also barred.

**Will a scheduled run update the dashboard with nobody watching?**
That has not been tested, and the file labels unattended publishing unverified. For as long as it stays untested, a scheduled pulse run checks for the tools and falls back if they are missing. Skills must never claim that a scheduled run published anything, because only that run's tool results show what occurred.